**Questions and answers: company figures and their S&P Capital IQ citations**

*Which figures show the company's own financials in an earnings-preview-single report?*
The skill, part of the S&P Global plugin in anthropics/financial-services, assigns these to Figures 1-4. Figure 1 combines bars and a line for quarterly revenue and diluted EPS (earnings per share) across 8 quarters. Figure 2 plots gross and operating margins as two lines over the same number of quarters. Figure 3 shows year-over-year revenue growth in green or red bars. Figure 4 is a segment revenue table with the columns Segment, Latest Q Rev ($M), % of Total and y/y Change. Every figure is numbered in sequence and has a title and a source line.

*How is a raw number such as diluted EPS cited in the appendix?*
By the MCP function, meaning the data tool call, that returned it, together with its key parameters. The skill's example for Walmart reads:

```
S&P Capital IQ — get_financial_line_item_from_identifiers(identifier='WMT', line_item='diluted_eps', period_type='quarterly', period='Q3 FY2026')
```

Revenue is cited through the same function with `line_item='revenue'`. The general pattern is `S&P Capital IQ — [function_name](identifier='[TICKER]', line_item='[item]', period_type='[type]', period='[Q# FY####]')`.

*Is the label "S&P Capital IQ" enough?*
No. The skill prohibits a bare label, since a reader has to see exactly which tool call yielded each number.

*What do citations for prices and market capitalization look like?*
The examples use `get_prices_from_identifiers` with `periodicity='day'` for prices and `get_capitalization_from_identifiers` with `capitalization='market_cap'` for market cap, each with `identifier='WMT'`.